The `docket-watcher` template in Anthropic's anthropics/claude-for-legal repository leaves delivery of its output to the deploying team, which must decide where each piece goes. Its README describes three routes. The team's docketing system ingests `./out/deadlines.yaml`. The narrative report goes to Slack, email or a matter management workspace. Critical flags are routed to whichever people the team wants alerted.